**Glossary for searching Claude models and effort levels by cost**

**Cell.** One Claude model tier paired with one effort level and run against an eval. Cells form a grid with a row per tier and effort increasing to the right.

**Incumbent.** The configuration that a new cell must displace.

**Noise bar.** The amount an eval's score varies with no configuration change. It is measured ahead of the walk, from repeated incumbent runs or from pass@k over existing results files. Its purpose is to give a concrete number to the margin over the quality floor and to the promotion rule that decides when a cell becomes the incumbent.

**Dead dial.** The condition in which a higher effort setting produces no change in realized thinking tokens for a model family. Cells further right are then duplicates that cost more, so the row is treated as exhausted. Verify that the dial is alive before attributing anything to a rightward step.

**Bottom-up blind spot.** The gap left by a sweep that begins with cheap cells. If quality is fine and cost is high at a lower tier, the sweep has no reason to escalate, and a cheaper and better cell one tier up at low effort goes untested.

**Next-tier-up probe.** A single run of the next tier up at low effort, added to a bottom-up sweep to close that blind spot.

**Inversion.** The outcome in which a higher model tier is the cheaper choice.

**Small-budget entry.** A defensible shortcut with two conditions: the whole budget covers only a cell or two, and the round-0 diagnostic reads "exception class". The search moves directly to the same-tier successor model at low effort and knowingly risks missing the inversion.